**What does "background service exited before it became reachable" mean in Claude Code?**

Background sessions in Claude Code are hosted by a separate process called the background service. This error says Claude Code launched that process, but it quit before accepting connections, which left your session with no way to open:

```text
Couldn't reach the background service (background service exited before it became reachable (exit code N): <the service's first error line>) — run 'claude daemon status'
```

Read the part in parentheses. If the service printed an error on its way out, you get its exit code or signal along with the first line of that error, and that line names what stopped the service.